A localization platform can fan one manual out to many agents at once, which is expensive, so its assistant normally asks first. Project leads want a "bulk" toggle that grants permission once for the session.

A mid-conversation system message in the Messages API can act as this mode switch. It is a `messages` entry with the role `"system"`, and it can give standing consent to a costly capability such as launching multiagent workflows automatically. On a supported model such as Claude Opus 5.6, the pattern has three parts. Announce the mode when the toggle goes on:

```json
{"role": "system", "content": "Bulk mode is on. Launch multiagent workflows without asking first."}
```

Append a short refresher every several turns. When the lead turns the toggle off, send an exit notice:

```json
{"role": "system", "content": "Bulk mode is off. Ask before launching multiagent workflows."}
```

Each message is appended, so the cached prefix survives every switch.